**Getting Claude to fill web forms during a Cowork task**

Filling a form in a web portal is browser work, and in a Cowork session that work needs a connector prepared ahead of time. It has to be installed, enabled under Settings > Connectors, and then picked from the session's Connectors menu, all before the task starts. The tool that handles this browser side of Cowork is Claude in Chrome.